After a weekly sync, every customer of a threat-monitoring vendor lost their access badge in the admin console. Fatima traced it to a script that pulled all customers at once, found an empty set of access levels and stored "none".

The script misread the Claude API. A user profile, the record of one end customer, lists Cyber Verification Program tiers in `programs.cyber.tiers`, and a response reports either every tier or none. Retrieving a profile normally gives a key for every tier (`a`, `b` and `c`), whether or not it applies to the profile. The list of user profiles gives this instead:

```json
"tiers": {}
```

An empty map means that tiers were not reported. It does not mean that they are inactive. Fatima's fix is to treat `{}` as unknown and retrieve the profile. Under `user-profiles-2026-09-04` and earlier beta headers, `programs` is absent altogether.